To let another person's texts reach a Claude Code assistant through the iMessage plugin, the user adds that person's handle, meaning a phone number such as the example `+15551234567` or an Apple ID email such as `them@icloud.com`:

```
/imessage:access allow +15551234567
```

Until then the sender's messages are discarded without any automatic reply. This behavior comes from the plugin's default policy, `allowlist`, which is the default since the plugin reads the user's personal `chat.db`.